**A test that expects a `thinking` block fails on a successful call**

Consider a test suite that calls a Claude 4.5 or earlier model with `thinking.type` set to `enabled` and asserts that the response includes a `thinking` block. The Messages API call goes through, yet the assertion fails. Check whether `messages` ends with an `assistant` message. That ending is a prefill, and on these models it causes the API to treat extended thinking as off without reporting an error.